**MCP connector, server tool and programmatic calls are never async**

The MCP connector, server tools and programmatic tool calling can all appear in a Claude Messages API request that uses async tools, with limits. Their own calls can't be async. An async call is one that your application answers with `status: "running"` and finishes later with another `tool_result`. With programmatic tool calling, a `tool_use` block whose `caller` field names code execution came from Claude's code, and it needs a final result.